**Tax Season Organizer: PayPal and Stripe payments**

When preparing year-end 1099s, Anthropic's `tax-season-organizer` skill (small-business plugin) instructs Claude to pull every "Goods & Services" payment sent through PayPal and every transfer or payout to external parties made through Stripe. The skill notes that PayPal issues its own 1099-K form to contractors above the threshold, and it applies the same caveat to Stripe. These processor payments are flagged separately in the output so that the accountant can determine whether a 1099-NEC, the form the skill flags for contractors paid for services, is also needed.